A creator who shares an AI app built in Claude pays nothing for the usage of the people who run it, Anthropic stated on July 25, 2025. The reason is where the usage lands: each user's API calls count against that user's own subscription rather than against the builder's. This cost model belongs to Claude-powered artifacts, the artifacts that interact with Claude through an API.